"Scale through internal expertise" is the third rollout step in Anthropic's article "How to scale agentic coding across your engineering organization." As more people use the tools, the pilot group of early developers moves into an advisory role, running workshops, creating educational content and helping others who hit challenges. The article says this tends to work better than external training programs, because internal champions understand the specific environment, can provide examples from actual projects and know the organization's particular pain points.